Every time a new site opens, Amara's script at a construction company appends that site's addresses to the company's approved list for the Claude API, and nobody has ever pruned the closed sites. This morning the update came back with HTTP status 400.

The error from the beta IP Allowlist API, which manages an organization's list of IP address ranges, was:

```
error_code: "ip_allowlist_too_many_ranges"
```

It means the list would grow past the most ranges it can hold. The limit appears in the error's `details` as the number `max_ranges`, so Amara can compare it with the length of the list she sent. Because `POST /v1/organizations/ip_allowlist` removes any range the request leaves out, she can drop the closed sites by omitting them.

This error concerns the list's total size. A separate error, `ip_allowlist_too_many_changes`, covers how many ranges a single request adds and removes.